**Q: A payout in my close packet is marked `UNRECONCILED_IN_LEDGER`. That means it never made it into my books, right?**

A: No, the payout is in the ledger. In the close packet format used by the month-end-prep skill in Anthropic's small-business plugin, `UNRECONCILED_IN_LEDGER` marks the bank-feed case: the payout exists as a ledger line, but that line has not yet been matched to a document. The skill's Close Packet Format Reference calls this "the usual Xero shape." On the Reconciliation sheet, which compares ledger deposits with processor settlements, this status gets a yellow fill. `MISSING_IN_LEDGER` is a separate status with a red fill.